Duplicate agents are piling up at a property-management company. Its Rust service defines a fresh Claude agent, with the same name, model and prompt, whenever a tenant files a maintenance request.

In Claude Managed Agents (beta), agents are persistent: an agent is created once and afterwards referenced by its ID. The call to `client.beta().agents().create(params)` belongs in setup, and the returned `id` gets stored. The request handler then starts a session, which points to the stored agent ID and a stored environment ID. With the Rust SDK (the `anthropic` crate), that looks like this:

```rust
use anthropic::types::beta::sessions::SessionCreateParams;

// agent_id and environment_id were saved during setup
let params = SessionCreateParams::builder()
    .agent(&agent_id)
    .environment_id(&environment_id)
    .build();
let session = client.beta().sessions().create(params).await?;
```

The recommended alternative to creating agents in code is to define them as version-controlled files synced with `ant apply`.